`rbac_group_id` is the only path parameter of the Get RBAC Group Claude Code Managed Settings endpoint in the Claude API. It is a string that holds the ID of the RBAC Group whose Claude Code managed settings are being retrieved. These IDs begin with the prefix `rbac_group_`, as in `rbac_group_012rppKaSVsmTo6NqRDXQXNF`. The endpoint is part of the Claude Code Managed Settings API, in beta for Claude Enterprise organizations only.